**We abandoned a CA replacement on our Claude Enterprise MCP tunnel and returned to the previous CA, but I'm unsure every Docker Compose host followed. How does that affect cleanup?**

Treat the new certificate authority (CA) as possibly still in use. If a proxy, including one on an added host, might still serve a certificate from the new CA, put that CA's fingerprint on your in-use list before anyone revokes anything. A CA on that list isn't revoked.

The alternative is to first finish going back to the old CA on each host, and then you don't need to add the new fingerprint. Revoking a CA that an install still uses makes its requests fail immediately. For research preview tunnels, this applies from release 3.0.0.